TheySaid's listing in the Claude marketplace describes three things that its AI testers do during a usability test. They navigate the product under test, they surface friction points, and they deliver findings in plain language. The listing claims that these are findings "you can act on immediately", which is its own description of the plugin's output.